The SWE-bench Pro subset and Terminal-Bench 3 share a format: an agent works alone on a single written task, and tests check the result. Anthropic used both to measure Claude model upgrades. A saving recorded on such a benchmark can be larger than the one other work sees. For the move from Claude Opus 5 to Claude Opus 5.5, cost per solved task fell 78% on the SWE-bench Pro subset, while the saving on typical workloads is 40%.